**From what I remember, the Qase Test Management plugin on the Claude marketplace has 13 tools, and not all of them start with the qase prefix. Have I got that right?**

That is correct on both counts. The Claude marketplace listing for the Qase Test Management plugin shows 13 tools. Eleven of them begin with `qase_`:

- `qase_api`
- `qase_case_upsert`
- `qase_ci_report`
- `qase_defect_upsert`
- `qase_discover_tools`
- `qase_get`
- `qase_project_context`
- `qase_regression_run`
- `qase_result_record`
- `qase_run_upsert`
- `qase_triage_defect`

The remaining two begin with `qql_`:

- `qql_help`
- `qql_search`

Three of the names end in `_upsert`, namely `qase_case_upsert`, `qase_defect_upsert` and `qase_run_upsert`. Two mention defects: `qase_defect_upsert` and `qase_triage_defect`. The plugin that supplies these tools is described on the marketplace as an integration with the Qase Test Management Platform.